**Stopping early when the settings file is missing or unreadable**

Before a bash script parses a Claude Code plugin's settings file, such as `.claude/my-plugin.local.md`, it can confirm that the file is present and readable. A missing file produces "Settings file not found" and an unreadable one produces "Settings file not readable", both on stderr and both followed by `exit 1`. These checks are among the validation techniques in the plugin-settings parsing guide of the plugin-dev toolkit.

```bash
if [[ ! -f "$FILE" ]]; then echo "Settings file not found" >&2; exit 1; fi
if [[ ! -r "$FILE" ]]; then echo "Settings file not readable" >&2; exit 1; fi
```